"Certificates refresh themselves, so we can close this ticket," writes an engineer at a craft brewery, where Claude answers questions about fermentation batches from an in-house server. The certificate's date has indeed moved forward on schedule.

Closing the ticket would leave one date unwatched. In a Claude Enterprise MCP tunnel installed with a setup token or with "Your own CA", the daily renewal signs each new server certificate with the install's certificate authority (CA), but it never looks at when that CA expires. Healthy renewal is therefore no evidence about the CA, and an expired CA makes requests through the tunnel fail.

The CA's date needs its own check. An Owner or Primary Owner opens the tunnel's page from **Organization settings > Tunnels** in claude.ai and reads it there. The engineer can then set a reminder for that date, separate from the server certificate check.